A maintainer of a busy community project wonders whether agents that learn from comments hold up beyond a demo, with many outside contributors and several different jobs to automate.

Warp, the AI-powered terminal company, offers one data point. As of the August 26, 2026 article on claude.com, Warp ran its skill-based self-improvement pattern across its entire open-source repo. In that pattern a base skill file holds an agent's instructions and an improver skill proposes edits to it from human feedback. Warp did not use a single agent for everything: it had separate spec-writing, review and triage agents, and each carried its own self-improvement loop. Founder Zach Lloyd described the scale: "At Warp we're using a loop to manage our whole open source repo. We have hundreds of people contributing and we're doing thousands of code reviews."